**Briefing: What the Celigo Connector for Claude Claims, and Which Tools Go Beyond Listing**

*The vendor's position.* Celigo presents integrator.io as an intelligent automation platform for mission-critical use cases, "from deterministic to fully agentic," and says it was built for limitless scale. In its Claude marketplace listing, Celigo states that the connector opens up its connectivity and composite services to agents. Hundreds of connectors stand behind those services, and the goal Celigo names is real business context for whatever problem an agent is solving.

*Reading the tools by verb.* Every tool name shown for the connector starts with one of five verbs: list, get, install, cancel or delete. Most start with "list". The two tools for EDI (electronic data interchange) both belong to that majority: `list_edi_profiles` and `list_edi_transactions`.

*Get.* Four names begin with this verb. They are `get_schema`, `get_skill`, `get_flow_error_retry_data` and the storage tool `get_storage_file_download_url`.

*Install.* A single tool, `install_template`, uses this verb.

*Cancel.* The second storage tool, `cancel_storage_upload`, falls here, together with `cancel_flow_run`.

*Delete.* Two tools are deletion tools: `delete_resource` and `delete_lookup_cache_data`.

*Summary for a reviewer.* Of the 24 tool names shown, 15 begin with list and four with get. The remaining five are named for installing, cancelling or deleting something.